Verifying that nothing broke is the last step of turning on an IP allowlist (beta) for a Claude Platform or Claude Enterprise organization. For Claude Enterprise, have people on every network try opening Claude and report whether it still works. For applications, keep watching long enough to cover infrequent work, such as a nightly batch script or a weekly report, and add any address that was overlooked. The response that signals a missed address is a 403 `permission_error`.